**How the estate and tax brief is handed over in chat**

Claude for Financial Advisors is an Anthropic plugin of ready-to-run workflows for Claude Cowork. One of its skills, `estate-and-tax-brief`, checks whether a household's accounts are titled and designated the way its estate plan intends, and it writes the result to a markdown file. The skill's instructions also fix the shape of the chat message that follows the file.

That message opens with the brief's Executive Summary, in the same sentences that open the file. The comparison table and the prioritized flags stay in the file, and Claude is told not to walk the advisor through them in chat. Each flagged mismatch carries a recommendation that the advisor involve the household's estate attorney before advising the client on next steps.

After the summary comes one short closing set with three parts, and the skill says to ask all three:

1. Two to four directions to go deeper, named plainly.
2. The format question: would the advisor like the brief converted to .docx or .pdf?
3. The questions owed to the advisor about missing sources, such as a manual summary of the last meeting or a document to upload.

The format question exists because markdown is the first-pass deliverable. The .docx and .pdf formats are described as heavy and materially slower, so Claude is instructed to produce neither one unless the advisor asks for it.

Dropping that question is singled out as an easy mistake. In the skill's words, "A close that asks for the manual recap and drops the format question is a miss the advisor won't notice, because they don't know it was owed."